**We're importing chat transcripts from another system as history for Claude. Should the old one-off operator notes get `clear_at: "next_user_message"`?**

Probably not. In the Claude Messages API, that setting makes a system message turn-scoped (beta, header `mid-conversation-system-clear-at-2026-08-21`), so it renders only while no user message follows it. In history you write yourself, such as an imported transcript or few-shot examples, a note followed by an assistant turn and a user message never renders.

Decide per note. If the model should see it, leave `clear_at` unset and it renders on every request. If not, leave the message out.

Resending a conversation with the thinking blocks Claude returned is a different case: there, every message must stay exactly as it was, `clear_at` included.